**Name, command and defaults of the tunnel's renewal CronJob**

`-cert-renew` is the suffix that Anthropic's MCP tunnel Helm chart appends to the Helm `fullname` to name its certificate-renewal CronJob. The job exists only with programmatic access, the mode that uses Workload Identity Federation. Each day it executes `setup renew-cert` at the time given by `serverCert.cronSchedule`, whose default is `0 0 * * *` UTC. A run changes nothing unless the server certificate has come within `serverCert.renewBefore` of expiry, and that window defaults to 30 days. MCP tunnels on Claude Platform are in research preview.